`Anthropic-Allowed-Tenant-Ids` is the header that applies tenant restrictions in Claude for Government. Its value is a comma-separated list of tenant IDs. The agency's network appliance injects it on every request that it forwards to Claude for Government. That appliance can be a forward proxy, a secure web gateway, or a similar device able to inspect and modify HTTPS traffic. With one allowed tenant, the header looks like this:

```text
Anthropic-Allowed-Tenant-Ids: umb_00000000-0000-4000-8000-000000000000
```